**Q: Both my hooks and my tests get a `$` argument. Same object, I assume?**

They share a name but differ. In a Claude Code mod, a hook's `$` is the mods API. In a test written with `claude-code/testing`, `$` is the test's own object, and it plays the part of Claude Code.

Each of its methods fires the event of the same name, sends it through your mod's hooks, and resolves to the result. For example, `$.tool.call({ tool: 'Bash', command: 'ls' })` fires `tool.call`. The methods `$.command.run`, `$.prompt.submit`, `$.session.start`, and `$.turn.complete` follow the same pattern. The `$.classic` methods are a separate group: `$.classic.Stop` and the others fire a settings hook event.